**Q: I've got the Claude desktop app open. What does using Cowork actually look like, start to finish?**

Your side of Claude Cowork has three parts. Point it at a folder on your computer, connect the apps where your work lives (Gmail, Slack, Google Drive and your calendar are typical examples), and describe what you want done. From there Claude takes over: it makes a plan, works through the steps, and draws on whichever tools and files the job calls for. When it finishes, it saves a real deliverable back to the folder you chose, so the result is waiting with the rest of your files.